**I pasted the client ID and scopes into the settings for our self-hosted Claude Managed Agents server. Can developers log in from the command line right away, and is copying the sample scopes fine?**

Restart your servers first. Terminal login takes two fields in the issuer entry (your identity provider's block under `auth.issuers`), and the restart follows the edit:

```yaml
login_client_id: 0oa1b2c3d4e5f6g7h8i9
login_scopes: [openid, cma-server.access]
```

Those values are examples, so check them against your provider. `login_client_id` identifies the native application that you registered. `login_scopes` has to list whichever scopes your provider needs in order to issue a token whose `aud` claim appears in the same entry's `audiences` list. With `audiences: [api://cma-server]`, choose the scopes that produce a token carrying that audience.